A reviewer of a termination memo needs to know when its citations came from training knowledge and not from a research tool. That disclosure goes in the reviewer note's **Sources:** line, never in a standalone banner above the memo, and each affected citation keeps its inline `[model knowledge — verify]` tag. It is triggered when Westlaw, CourtListener or a firm-configured research MCP returns no results or none is configured. Anthropic's employment-legal plugin calls this step the research-connector pre-flight, which its `termination-review` skill has Claude run before producing the memo.